The `session.thread_status_idle` event in Claude Managed Agents (beta) signals that a thread, one agent's event stream within a session, is awaiting input or is paused at the session's shared budget. Code that drains a per-thread stream should break on this event. The Python SDK opens such a stream with:

```python
client.beta.sessions.threads.events.stream(thread_id, session_id=session_id)
```

After breaking, check the event's `stop_reason` as you would for the session-level `session.status_idle` event; the two have the same shape. A value of `budget_reached` means the budget paused the thread.